# Briefing for an operations team inheriting a multiagent service

The service you are taking over runs on Claude Managed Agents and uses multiagent orchestration, in which the agent that a session runs hands work to other agents. Four operating facts affect your daily work.

**It is beta software.** The status is beta for every model, and requests need this beta header:

```text
managed-agents-2026-04-01
```

**Platform coverage is uneven.** The Claude API, Claude Platform on AWS and Claude Models on Google Cloud (Anthropic managed) all offer the feature. Amazon Bedrock offers it in narrower form: an agent's `multiagent` block there must use the `coordinator` type, and advisor models (models the primary thread consults for guidance) can't be used.

**Transcripts accumulate.** A session is a stateful resource, and its transcript persists until you delete it, so cleanup is your job. The feature isn't eligible for zero data retention; self-hosted Managed Agents under Legacy ZDR is the sole exception. It isn't eligible for HIPAA either, which holds for all Managed Agents sub-features. The endpoints concerned are `/v1/agents`, `/v1/sessions` and `/v1/environments`.

**Old sessions outlive a type migration.** When an agent is updated from `coordinator` to `multiagent_20261001`, sessions that were created earlier aren't changed. Only a session created after the update uses the new `multiagent` block. During a rollout you can therefore have two groups of sessions for one agent. A `coordinator` agent can't start workflow runs (background programs that run many agents), while the new type enables them by default. When a report says that a migrated agent lacks a new ability, compare the session's creation time with the time of the update before you inspect the agent's settings.